A consultant who builds business front ends in SAPUI5 spends much of her day switching between tasks: starting new applications, checking that existing ones are valid, looking up how an API works, and confirming the recommended way to write something. She wants Claude to have help with that framework while she works.

The SAPUI5 MCP Server, a plugin listed in the Claude marketplace, addresses this. Its listing describes it as an "MCP server for SAPUI5/OpenUI5 development," so it covers OpenUI5 projects as well as SAPUI5 ones. The listing names three uses: creating and validating apps, accessing API docs, and getting development guidelines. Those uses match the tasks she moves between. To set it up, she opens the plugin's page at claude.com/marketplace/plugins/sapui5-mcp-server and selects "Add to Claude."